**What setting Claude's thinking flag proves, and what to check next**

Setting the thinking flag for Claude on Amazon Bedrock only proves that the request was accepted. Three checks show what the thinking did. First, confirm that the response has both reasoning content and final text; a `redactedContent` field means thinking ran but the text is encrypted. Second, read the reasoning and check that it genuinely reasons about the question rather than restating it. Third, compare a simple question with a hard one. With adaptive thinking on Claude Opus 5 or Claude Sonnet 5, and `display` set to `summarized`, the hard one should get noticeably more reasoning.